A department head goes looking for last quarter's Claude usage analysis before a planning meeting, and it's missing from the list where it used to sit. She asks an administrator whether it was thrown away.

It may only have been archived. Archiving a Smart Report, an aggregate analysis of the organization's usage over a date range, hides it from the organization's default report list. The Compliance API records this in its activity feed as `claude_insights_report_archived`. The action is taken by an organization admin or by the delegate who ran the report, meaning a member whom the organization allowed to run reports on a limited scope.

Permanent deletion of an archived report is a different type, `claude_insights_report_deleted`, so the administrator queries both:

```http
GET /v1/compliance/activities?activity_types[]=claude_insights_report_archived&activity_types[]=claude_insights_report_deleted
```